**`external_storage.failed` and `external_storage.recovered` share a first step**

`external_storage.failed` reports that a customer-owned storage bucket failed Anthropic's daily check, and `external_storage.recovered` reports that it passed again. Both come from Claude API organization webhooks (beta), and both start the same routine. Return a `2xx` status, get the bucket named in `data.id` through the Admin API, and let `status.healthy` decide what happens next. Getting the bucket runs no live test. `status.healthy` describes the latest check that reached a result, and `status.last_checked_at` gives the time of that check.